An IT administrator at a machine shop has the plant dataset rebuilt overnight and does not want staff approving identical part number corrections every morning. In Claude for Manufacturing, the `data-consolidate` skill solves this by remembering each approved normalization, meaning a rule that makes two spellings of a key match.

Each approved rule is saved to the profile's `### Approved normalizations` list, where the plant's memory lives per `../../shared/replies.md`, and Claude's reply says that it was saved. An entry records four things: the rule, both spellings, who said yes, and the date.

Every later run applies the rules on that list and only those. The skill's reason for the list is that an overnight run rebuilds the dataset, and without it every night would re-propose the same fixes.